At 80% of a linked app's monthly limit, and again at 100%, an email goes to the admins of the Claude Console organization paying for that app's Claude usage. With a $50 limit, those points are $40 and $50. The messages are part of linked billing, the beta feature for paying Anthropic directly for usage in a third-party app. Not every organization receives them, and none is sent when the limit is $0.